Eight hours of uninterrupted work with real progress is what Cognition's Silas Alberti woke up to after asking a model at bedtime to continue a task until morning. He had never seen that from a model, and he counted it among the true step changes that arrive about once a year. Alberti calls this property the horizon, the length of time a model stays self-sufficient, and named it the largest difference he noticed in Claude Fable 5.